On Claude Platform, a beta header opens access to experimental features and new model capabilities ahead of their inclusion in the standard API. Threshold compaction illustrates the mechanism. It is a beta that makes the Messages API summarize older context when input tokens reach a trigger (150,000 by default, at least 50,000), and a request reaches it by including the header `compact-2026-01-12`.